**Where do codes appear in a marketplace validation report?**

*First time parsing one of these. Which fields should I read, and what if the value is new to me?*

A report from the Claude Enterprise Plugins API holds stable codes in three positions. New codes might be added, and the position tells you how to treat one you don't recognize:

- `manifest_error_code`: the content could not be validated.
- `error_code` on a `plugin_errors` entry: the plugin would be skipped.
- `error_code` on a warning: validation found no reason to skip the plugin.

With the Python SDK:

```python
import anthropic

client = anthropic.Anthropic()

report = client.organization.plugin_marketplaces.validate_repository(
    repository_url="https://github.com/example-org/claude-plugins",
)

if report.manifest_error_code:
    print("not validated:", report.manifest_error_code)
for entry in report.plugin_errors:
    print("would be skipped:", entry.name, entry.error_code)
for entry in report.plugin_warnings:
    for warning in entry.warnings:
        print("warning:", entry.name, warning.error_code)
```